While reviewing a colleague's pull request for a Zoom meeting bot, a team lead notices that the webhook handler opens a new connection every time a "started" event arrives. He asks whether anything stops it from connecting twice to one stream.

Nothing does, and the Zoom plugin's RTMS lifecycle document, in Anthropic's knowledge-work-plugins repository, treats that gap as serious. RTMS is the Zoom mechanism that streams meeting, webinar and session media to a backend over WebSockets. The document's wording is: "**CRITICAL**: Track active sessions to prevent duplicate connections!"

The fix is for the backend to remember which streams it is already connected to. In the document's example, a Map records each active `rtms_stream_id`. A start event for a stream that is already recorded gets ignored, and a stop event removes the entry. The lead asks his colleague to add that check before any connection is opened.